Carla manages a mixed Windows and Mac fleet. She pushed Claude Code's lock-down settings as a file, but machines that also receive registry or configuration-profile policy behave as if most of the file weren't there.

By default, an OS policy, such as an HKLM registry policy or a managed-preferences plist, replaces the Claude Code managed settings file for most keys. Carla's file holds the `parentSettingsBehavior: "merge"` opt-in, which lets apps that launch Claude Code pass settings, plus the five `allowManaged*Only` locks and their allowlists. She needs to put that whole snippet in both places: the OS policy and the managed settings file.

The file remains useful after she does so. On Windows, Claude Code can use the file when it can't read the registry, so the file's copy needs the same locks, allowlists, and opt-in as the policy.